**Refreshing documents daily while instructions stay put**

Retrieved documents in a Claude API application may be replaced every day while the system instructions above them barely change. Caching the two separately takes one `cache_control` marker for each, an approach known as multiple cache breakpoints. Developers also use it when they want explicit say over cached content to optimize cost. Good candidates include RAG apps with large document contexts, multi-tool agents, conversations that run long, and any application tuning different prompt parts on their own.